A startup founder with no law degree sets up an IP assistant, compares notes with a friend who is an attorney, and finds that their setups label work differently. That follows from the cold-start-interview skill in the ip-legal plugin, published in Anthropic's claude-for-legal repository. It calls for a role-conditional work-product header, meaning a header chosen according to the user's role.

When Claude writes the practice profile, it consults `## Who's using this` and puts the matching header in the `## Outputs` section. A lawyer gets the privileged/work-product header. A non-lawyer gets the research-notes header. The skill says, "Don't write both variants," so each profile carries exactly one. The founder's profile has research-notes, and the attorney's has privileged/work-product.